"What happened with INC-2023-Q4-011?" An IT analyst asks her team's report assistant this question and gets an answer built partly from a finance passage that never mentions the incident. She assumes the report is missing the details, but the ID appears several times in the relevant sections.

Anthropic's Claude with Google Cloud's Vertex AI course uses this very case to show a limit of semantic search, which matches text by meaning, in a retrieval-augmented generation (RAG) pipeline. The wanted results were the Cybersecurity and Software Engineering sections. Semantic search returned Cybersecurity and Financial Analysis instead: a section can be semantically similar without containing the identifier at all. For specific identifiers like this one, the pipeline should also run lexical search with BM25, which prioritizes sections that actually contain the search terms.